**`MCP config diagnostics` in Claude Code**

`MCP config diagnostics` is the section to look at when checking a managed machine with `claude mcp list`. It can list errors for the enterprise config, meaning the `managed-mcp.json` file an administrator deployed to define the organization's MCP servers. If the file's servers are missing from the list and this section shows such errors, the administrator corrects them first. The user then restarts Claude Code.